**Where to configure seat-tier, group, and organization default limits in Claude Enterprise**

An admin who wants to change the default spend limit for a seat tier, a group, or the entire organization does so in claude.ai settings. The Claude Enterprise Admin API, a public beta for Enterprise organizations with usage credits enabled, sets limits only for individual members. An attempt to write a broader default through it fails with status 400 and the message "scope.type: not yet supported", because `POST /v1/organizations/spend_limits` takes no scope type other than `"user"`.